**Q: What should I put in the pull request description when `httpx2` shows up in our repo for the first time?**

One line on where the package comes from is enough. Reviewers and supply-chain scanners flag unfamiliar names as possible typosquats (lookalikes of known packages), so answer the question before it is asked. For example:

> `httpx2` is the HTTP dependency of the `anthropic` Python SDK 1.x: the maintained fork of `httpx` by its original author, published by Pydantic (`github.com/pydantic/httpx2`), version line 2.x.

That sentence tells a reviewer why the package is there, who wrote it, who publishes it, where the code lives and which versions to expect.